Tomás leads a small game studio where developers run Claude Code on different models. One colleague asks why her Opus 4.6 session seems to have one fewer reasoning setting than his Opus 4.7 session.

The setting is the effort level, which controls how much the model reasons, and the levels available in Claude Code depend on the model:

| Model | Levels |
| :- | :- |
| Fable models | `low`, `medium`, `high`, `xhigh`, `max` |
| Opus 4.7 and later, Sonnet 5 and later, Haiku 5.5 | `low`, `medium`, `high`, `xhigh`, `max` |
| Opus 4.6 and Sonnet 4.6 | `low`, `medium`, `high`, `max` |

Her Opus 4.6 lacks `xhigh`, as does Sonnet 4.6. Any model outside this table does not support effort at all.